**Which tool needs the Opus 5.6 prompt snippets?**

An engineer at a freight company uses Claude in two ways. His shipment-tracking backend sends requests to the Claude API, and he writes that backend with Claude Code. After finding Anthropic's suggested system prompt text for Claude Opus 5.6, including one snippet that asks for progress updates and another that keeps research focused, he starts pasting them into both places.

Only the backend is a candidate. The Claude Opus 5.6 prompting patterns are written for applications that call the API directly, where the developer composes each request and system prompt. Claude Code builds its own requests and prompts, so the snippets don't need to be added to Claude Code itself. He can leave Claude Code alone and add a snippet to the backend's prompt where he sees the behavior that it addresses.